A bookkeeping helper built on Claude Managed Agents needs a breakdown of each agent turn: how much time went to the model, how much to shell commands, and how much to checking the result. Its developer began adding timestamps to the event log by hand.

OpenTelemetry tracing from the Claude API already records that breakdown as spans, the individual steps of a trace. Inside each `anthropic.session.turn` span are:

- an `anthropic.model_request` span for each model request
- a tool span, such as `anthropic.tool_use bash`, for each tool that the API runs, apart from some excepted cases listed in the tool span reference
- a span for each outcome evaluation

A turn can also contain a nested `anthropic.session.turn` span for a turn on another thread. Because of the exceptions, the developer shouldn't assume that every tool use has a tool span.